**Q: An MCP tool in my agent returns links to files, and right now I'm scraping them out of the result text with a regex. Is there a cleaner way in the Claude Agent SDK for TypeScript?**

Drop the regex and read `tool_use_result.resourceLinks`. Version 0.3.257 of the Claude Agent SDK for TypeScript added it on user messages that carry MCP tool results. It holds the `resource_link` blocks that the tool returned, so a host application can render the returned files without parsing the result text. For an MCP tool call that was automatically moved to the background and then completed, the same release added a separate place to look: the optional `resource_links` field on `task_notification`.